An advisor who wants Claude to read their meetings, contacts and documents without altering any of them can use the Jump connector from the Claude marketplace. Its access is read-only: the Jump listing states that "nothing is created, changed, or deleted." What Claude can reach matches what the advisor already sees in Jump, because every request is scoped to that person's authenticated Jump account.